Usage and cost data is available through one API whether an organization is on Claude Console or Claude Enterprise. In an Anthropic SDK, the calls go through `.usage` and `.cost` beneath `client.beta.organization.analytics`, and together they form the Usage and Cost Analytics API. Seeing `.analytics` in a call path does not by itself identify the API, because the distinct Claude Enterprise Analytics API uses that accessor as well.